**Q: In a hand-written `ToParam` in the Anthropic SDK for Go, how do I set an optional scalar so a missing value doesn't turn into zero?**

Set the `param.Opt[T]` field with this helper, where `X` stands for the field:

```go
paramutil.ToOpt(r.X, r.JSON.X)
```

According to the review rules in the anthropic-sdk-go `REVIEW.md`, `paramutil.ToOpt` keeps absent and `null` apart from zero. A hand-written `ToParam` that sets an optional scalar field without it is reported as Important. The same list has a rule about unions: a type switch on `AsAny()` is flagged when it only reads a field that the union itself already carries.